A program analyst spends two days a week in the field and wants to draft reports with Claude between site visits. Her agency uses Claude for Government, so she assumes that she can install Claude on her phone and sign in with her work account.

That route is closed, because Claude for Government isn't available in the Claude mobile apps. Members of a Claude for Government deployment use Claude in the Claude apps that their agency makes available, and Claude Desktop is one example. Which apps the analyst can use therefore depends on what her agency has made available. She should plan her drafting around one of those apps, such as Claude Desktop if the agency offers it, and leave the mobile apps out of her plan.